Automatic skill activation is how one WordPress plugin for Claude is put to work: the user asks Claude to build a WordPress project, and the skills suited to the request turn on by themselves. A request could concern a theme, a plugin, a custom block or an online store. This usage is described in the claude.com marketplace listing for Build with WordPress.